**My team makes designs in Claude chats every day, but the Claude Design analytics barely move. Why so low? And where are its audit logs?**

The Claude Design usage analytics cover claude.ai/design only, which is the standalone Claude Design app. They don't include designs made in conversations or in the Artifacts tab, so your team's chat work isn't counted in those numbers. For a record of that work, the Compliance API records artifacts made in conversations and the Artifacts tab at the artifact level. As for the second question, standalone Claude Design doesn't support audit logs.